**Making Claude search and fetch only from sandboxed code**

To route Claude's web research through Python instead of direct tool calls on the Messages API, declare the sandbox as the one directly callable tool and restrict the web tools to it. Each web tool gets a cap of 10,000 uses, fetch allows 1,000,000 content tokens, and results stay out of the response. This setup is programmatic tool calling, defined as `TOOLS` in the Claude Cookbook's June 25, 2026 Python harness:

```python
TOOLS = [
    {"type": "code_execution_20260521", "name": "code_execution"},
    {"type": "web_search_20260318", "name": "web_search",
     "max_uses": 10_000,
     "allowed_callers": ["code_execution_20260521"],
     "response_inclusion": "excluded"},
    {"type": "web_fetch_20260318", "name": "web_fetch",
     "max_uses": 10_000, "max_content_tokens": 1_000_000,
     "allowed_callers": ["code_execution_20260521"],
     "response_inclusion": "excluded"},
]
```